**The prompt mentions a mentor, but none is configured**

A craft brewery's production-planning agent runs on Claude Managed Agents (beta). Its system prompt says to ask a stronger model before rescheduling tanks, yet no consultation ever happens. The developer never switched the capability on.

The advisor, a model that the session's primary thread can consult mid-turn, is disabled by default. It is turned on by the `advisor` setting inside the agent's `multiagent` block, and the enabled form has exactly two fields, `type` and `model`:

```json
{
  "multiagent": {
    "type": "multiagent_20261001",
    "advisor": { "type": "enabled", "model": "claude-opus-5-6" }
  }
}
```

Developers who know the advisor server tool on the Messages API should not look for `max_uses`, `max_tokens` or `caching` here, since the Managed Agents setting has none of them. On Amazon Bedrock, advisor models and the `multiagent_20261001` type are unavailable.